**Why a usage-report Project disappeared after a restart or backgrounding**

If a Claude Code session stopped reporting usage under the claude.ai Project that you picked during the session, a restart is one explanation, because that choice ends when Claude Code restarts. On versions earlier than v2.1.347, sending the session to the background also ended it. Version 2.1.347 and later let a background session carry the Project through restarts. The choice is also overridden whenever a source with higher precedence names a Project. These are the lifetime rules of the `/project` command, available on Enterprise plans from v2.1.345.